Critiquing a design, managing a design system, writing UX copy, auditing accessibility, synthesizing research and handing work off to developers are all tasks that one Claude plugin addresses. It is meant to speed up these workflows at any stage between early exploration and pixel-perfect specs. The plugin's name is simply Design, and a designer working in Claude Cowork can add it during setup.